What a person can see when reaching UKG data through Claude is limited by their existing UKG permissions. The connection uses that individual's own UKG sign-in, and anything outside those permissions stays out of view. This is how access works in UKG Bryte, the plugin in the Claude marketplace that brings an organization's UKG HR and workforce data into Claude. Its listing states the rule directly: "You see only what your UKG permissions allow."